**Q: Claude for Financial Advisors: which tasks do the skills cover?**

Anthropic lists five areas for the skills bundled in the Claude for Financial Advisors plugin:

- meeting prep
- portfolio rebalance reviews
- estate and tax briefs
- post-meeting follow-up
- compliance review

Two of the five concern meetings: one covers preparation beforehand, and one covers follow-up afterward. The remaining three deal with reviewing portfolio rebalances, producing briefs on estate and tax matters, and reviewing for compliance. These advisor skills ship in the same plugin as new connectors to portfolio platforms, CRMs, and planning tools.